The Android service patterns file, `service-patterns.md`, is an example document in the Contact Center skill of the partner-built Zoom plugin, kept in the GitHub repository anthropics/knowledge-work-plugins. Its path is `partner-built/zoom-plugin/skills/contact-center/android/examples/service-patterns.md`. The file supplies Kotlin code for four Zoom Contact Center patterns on Android: a chat pattern, a video pattern, a scheduled callback pattern and a cleanup pattern. The first three start a service and show its interface, and the last releases those services.